# Killing Chromium first and tidying up afterward

A farm-equipment rental service runs a Node agent in which Claude checks tractor availability on dealer sites. Its cleanup method stops the browser process on the first line and calls the parent class last, which looks natural to the author.

For a driver built on `BetaAbstractBrowserToolset20260801`, the beta browser toolset class in Anthropic's Python and TypeScript SDKs, the order should be reversed. A driver that overrides `close` runs the base class's `close` first, so that no call is still using the browser when it shuts down. Only then does it close its backend, the wrapper around the browser automation library:

```typescript
override async close(): Promise<void> {
  await super.close();
  if (!this.backend.closed) {
    await this.backend.close();
  }
}
```

The `closed` check skips a backend that is already shut. In Python the sequence is `super().close()`, then `self.backend.close()` guarded by `if not self.backend.closed`.